**Q: I've configured Claude Code to wait on MCP task results in the terminal. If I hit Esc, does the job carry on in the background?**

No, `Esc` ends the call. An MCP task is a long tool call that runs as a job on an MCP server, and you make Claude wait for its result in an interactive terminal session by setting `CLAUDE_CODE_MCP_AUTO_BACKGROUND_MS` to `0` or `CLAUDE_CODE_DISABLE_MCP_TASK_BACKGROUND` to `1`.

While Claude waits, pressing `Esc` ends the call, and Claude Code asks the server to cancel the task. The same thing happens when the call reaches the wall-clock limit or the idle timeout, the tool call time limits that apply for the whole task while Claude waits.